**Does the Growth Outlook in the initiating-coverage report template include upside and downside cases? I recall that it does.**

It does. The Growth Outlook section of the initiating-coverage skill's report template, in Anthropic's anthropics/financial-services repository, has a Financial Projections part with two elements. One is Scenario Analysis, a table or chart showing Bear, Base and Bull case projections. The other is Revenue Build-up, a visual showing how revenue grows from its current level to the projected level. Scenario Analysis may take either form, table or chart, and the build-up comes first in the template's order.